Claude Skills work alongside tools that a user has enabled through MCP connectors, which are connections that link Claude to services such as Google Drive. The Skill supplies packaged expertise and the connection supplies access to the tool. With Google Drive connected via MCP and a design Skill installed, a user can ask Claude to pull an existing presentation from their Drive and improve it.